**An async `run_tests` conversation in three requests**

`run_tests` is an example custom tool that takes 4 minutes. Used as an async tool in the Claude API, alongside the wait tool, it needs three requests:

1. The application sends the user's task, and Claude calls `run_tests`.
2. Right away, the application adds a `tool_result` with `status: "running"`. Claude says that the tests are running and calls `wait`.
3. When the tests finish, the application adds a result for `wait` and a second result for `run_tests` with the outcome. Claude reports which test failed.

The `wait` call stays unanswered between requests 2 and 3.